The founder of a small document-scanning app registered with a free webmail address two years ago. Now she is accepting an agreement in the Claude Console and wants her co-founder to receive the confirmation too.

The agreement is Anthropic's Business Associate Agreement (BAA), accepted when enabling HIPAA readiness on Claude Platform on AWS. On acceptance, Anthropic emails a record to the address entered during account setup. Before accepting, an administrator can normally enter one more address in the same domain. Because her setup address uses a public email provider, she can't add a second one.

One more condition matters. If any workspace has a customer-managed encryption key (CMEK), Anthropic might not email the record at all. In that case she should download the BAA from the **HIPAA compliance** card after accepting. She should also know that enabling HIPAA readiness is permanent and can't be disabled by an administrator.